`auth.claude.com` has no SDK coverage, so integrations with Sign in with Claude (Claude Platform, beta) call it over HTTP. In Python, the examples depend on two packages, `httpx` and `authlib`, and define the host and the app's redirect URI (where the browser returns after approval) as constants. The redirect URI below is a sample value.

```python
# Needs httpx and authlib
import httpx
from authlib.oauth2.rfc7636 import create_s256_code_challenge

AUTH = "https://auth.claude.com"
REDIRECT_URI = "https://app.example.com/claude/callback"
```